Each month Helen, who administers her company's Claude Console organization, asks developers in chat how often they paid extra for quicker Claude Code responses. The answers are guesses, and she wants real numbers.

The Console can give them. The quicker responses come from fast mode, which runs supported models such as Opus 5.5 at lower latency and a higher per-token price, and a Console organization pays for it together with the rest of its API usage. To split it out, Helen opens the Console Usage page or Cost page, opens the **Group by** menu and selects **Speed**. Fast mode usage is then separated from standard-speed usage.

If **Speed** isn't in the menu, she should check her dates. The option appears only when the selected date range includes fast mode usage.